**Old and new amounts of a changed spend limit**

The before and after amounts of an org-level spend limit show up in Anthropic's Compliance API feed only when the amount itself changed; a snooze or the removal of a snooze leaves them unset. The same condition applies to the action taken on reaching the limit (`notify_only` or `notify_and_pause`). In the `platform_spend_limit_updated` activity from `GET /v1/compliance/activities`, the old threshold is `previous_limit_usd`, the new one is `limit_usd`, and the action is `limit_action`. Read both thresholds as USD cents.